Of all platforms, the Claude API has the longest model list for compaction, the beta feature that replaces older conversation context with a summary. The list includes Claude Mythos 5.2, Claude Mythos 5.1 and Claude Mythos 5. It also includes Claude Mythos Preview, which no other platform lists. That Mythos coverage applies to both the Messages API, where compaction is opt-in, and Managed Agents, where it is always on.